A trivia-night app projects an agent's live commentary on a pub screen. When the laptop sleeps and wakes, the screen picks up again, but a whole round of commentary is missing.

The app reads `GET /v1/sessions/{id}/events/stream`, the server-sent events (SSE) stream that is the primary way to receive real-time output from a Claude Managed Agents session. That stream has no replay, so events emitted while the laptop slept aren't sent again.

The remedy is the same routine on every connect and every reconnect, in this order:

1. Open `GET /v1/sessions/{id}/events/stream`.
2. Fetch `GET /v1/sessions/{id}/events`.
3. Dedupe the two sets by event ID.
4. Proceed with displaying and handling events.

The fetch recovers the missed round, and deduping keeps an event from showing twice. The SDK methods `sessions.events.stream()` and `sessions.events.list()` are preferred over hand-rolled HTTP.